The `BetaWorkspace` object is the return value of Archive Workspace, an endpoint of the Claude API's beta organization API. In the example 200 response it has twelve top-level fields: `id`, `archived_at`, `compartment_id`, `created_at`, `data_residency`, `display_color`, `external_key_id`, `name`, `tags`, `type`, `user_profile_id` and `inference_data_privacy`.